**When Claude Code's install files aren't in their default places**

On macOS and Linux, a variable set in your shell can make the Claude Code install write somewhere other than its usual location. Versions that would go in `~/.local/share/claude/versions/` go to `$XDG_DATA_HOME/claude/versions/` when `XDG_DATA_HOME` is set. Lock files normally in `~/.local/state/claude/` are written to `$XDG_STATE_HOME/claude/` under `XDG_STATE_HOME`. Staged downloads shift from `~/.cache/claude/` to `$XDG_CACHE_HOME/claude/` with `XDG_CACHE_HOME`. The global config file, ordinarily `~/.claude.json`, becomes `$CLAUDE_CONFIG_DIR/.claude.json` if you have set `CLAUDE_CONFIG_DIR`.